A new marketing coordinator, Diego, wants to adjust how Claude works in his team's Slack channel, but he can't find a settings screen and has started searching for whichever administrator set it up.

What he needs is the channel's Configure page for Claude Tag, which lives on claude.ai. Two paths lead there from Slack. He can click the **Configure** link in the footer of any Claude reply in the channel, or he can send this message in the channel and follow the link that Claude replies with:

```
@Claude !configure
```

Diego doesn't have to be an administrator. Anyone in the channel who is also a member of the company's Claude organization can edit that channel's settings on the page. The exception is when an admin has restricted editing to admins, in which case ordinary members can't edit the settings there.